**What events can I expect when streaming from the Claude Messages API? Writing a `switch` in TypeScript.**

A message stream is made of six event types, which you read from `event.type` while iterating the result of `client.messages.stream()`:

- `message_start`: message metadata, once at the beginning.
- `content_block_start`: a new content block, such as text or a tool call, begins.
- `content_block_delta`: an incremental update to a block's content.
- `content_block_stop`: a block has finished.
- `message_delta`: message-level updates, with `stop_reason` and usage.
- `message_stop`: the message is complete, once at the end.

The three `message_` events describe the reply as a whole, while the three `content_block_` events describe the individual pieces inside it. To print text as it arrives, handle `content_block_delta` and check for a `text_delta`.